External Storage is the Admin API's term for a bucket you register as customer-owned storage with Enterprise Frontier Safeguards (EFS), which is in beta. The requests that set it up return an error in three situations. They fail until your organization has access to Enterprise Frontier Safeguards. They fail when they don't send the beta header. When you authenticate with an access token, they also fail if the token lacks the `org:admin` scope.